**Are advisor and evaluation threads async too?**

*Quick one. Claude Managed Agents session created with async tools on. It has subagents, workflow runs, an advisor and an outcome evaluation. I figure the setting is session-wide, so all of them are async?*

Three kinds of thread are covered and two are not. Creating the session with `async_tools={"type": "enabled"}` applies to the primary thread, to subagents and to the threads of workflow runs. When a call from any of those threads is waiting, it reaches the session stream as it comes, so your client sees waiting calls from subagents and workflow runs on that stream too.

The advisor's thread falls outside the setting, and so does the thread of an outcome evaluation.